A developer who wants to look up `@zoom/appssdk` methods grouped by what they do, whether initialization, context, authorization, meeting actions, UI, media, communication or layers, can find such a list in a Claude plugin. The file is `references/apis.md`, the API reference inside the zoom-apps-sdk skill. That skill belongs to the Zoom plugin, which helps plan, build and debug Zoom integrations and sits among the partner-built plugins of the GitHub repository anthropics/knowledge-work-plugins.